Newcomers to the Zoom Video SDK on Linux are advised to learn the concepts before writing feature code. The recommended sequence starts with the architecture pattern, moves to the Linux-specific point that only raw data is available because the Canvas API is missing, and then covers joining a session with a JWT. Environment setup follows, with PulseAudio configuration and the Qt5 libraries bundled with the SDK, and feature work is the final stage. This sequence is the Quick Start Path of the partner-built Zoom plugin's `video-sdk/linux` skill in anthropics/knowledge-work-plugins.